Assistant message prefill isn't accepted by Claude Haiku 5.5. A request whose `messages` list ends with a prefilled assistant message returns an error, and this counts as a breaking change from Claude Haiku 4.5. To migrate, a developer removes that trailing assistant entry so that `messages` ends with a user turn.